**Features you write yourself when you start from the sample async loop**

A coding agent that runs slow tools through the Claude Messages API may need to report interim output, take follow-up messages from the user, or survive request failures after the SDK stops retrying. It may also combine its own tools with server tools, the MCP connector or programmatic tool calling, or set `thinking` and `fallbacks`. None of this is in the sample Python async tool loop, which was kept short on purpose. That loop, based on the docs tutorial "Build an async tool loop", starts slow calls, answers them as running, waits, and delivers their late results.